**The empty-text filter in `toolResultContent` (TypeScript MCP client)**

The `content.filter` step in `toolResultContent`, from the TypeScript "Build an MCP client" tutorial (TypeScript MCP SDK 2.0.0 or higher), removes text blocks whose text is an empty string from a converted Model Context Protocol (MCP) tool result. Blocks that are not text, and text blocks with content, are kept. The step runs before the result goes to Claude because Anthropic's Messages API rejects empty text blocks.

```typescript
content = content.filter(
  (block) => block.type !== "text" || block.text !== "",
);
```